**Our recipe assistant on the Claude Messages API sends fixed house rules, then each shopper's pantry list, then their question. Which piece should carry the cache marker?**

Mark the last block of the house rules. In Claude prompt caching, an explicit breakpoint is a `cache_control` field placed on a content block, and it should sit on the final block whose prefix (that block plus everything before it) is identical across all the requests you want sharing a cache. The pantry list is per-request context and the question is the incoming message, so both form a varying suffix, just as a timestamp would. A breakpoint on either one hashes content that differs from call to call. Where the static prefix ends, the marker goes, and the varying blocks follow it unmarked.